**How do I pick the method for vetting our customers for zero data retention on Claude? There seem to be several.**

What Anthropic has told your company decides it. For a platform offering zero data retention (ZDR) to its customers ("end customers") on the models the check covers, there are three cases:

- **Anthropic approved your eligibility criteria in writing.** Apply them to each end customer. Anyone who doesn't meet them should also be checked against Anthropic's eligibility list.
- **You have no approved criteria.** Get Anthropic's eligibility list and check against that.
- **Anthropic said your end customers apply to Anthropic directly.** Follow the separate process called "Let end customers apply for zero data retention" instead of this check.

In the first two cases, an eligible end customer also needs a direct agreement with you.